Project tags in Claude Enterprise (beta) can be stacked: a single claude.ai project may carry several, holding one value per tag key. A tag key is a category such as `cost_code` or `team`. The project Market analysis, for example, has `cost_code` `CC-4410` and `team` `research`. A report grouped by one tag key sums usage and cost for each value, so every project tagged `cost_code` `CC-4410` contributes to the same total.